**New to this: with Managed Agents previews on, how do I know a message is beginning, and where is the text in what follows?**

An `event_start` event marks the beginning. With live previews enabled, a Claude Managed Agents stream emits it when a previewed event starts, announcing that event's `type` and `id`:

```json
{"type": "event_start", "event": {"type": "agent.message", "id": "sevt_01abc..."}}
```

When the announced type is `agent.message`, `event_delta` events follow, each holding a piece of text at `delta.content.text`:

```json
{"type": "event_delta", "event_id": "sevt_01abc...", "delta": {"type": "content_delta", "index": 0, "content": {"type": "text", "text": "Here is the summary"}}}
```

The `event_id` points back to the announced message. Deltas come only for `agent.message`; a previewed `agent.thinking` gets the `event_start` alone.